# Decision guide: which API provider should Claude Code use?

Claude Code reaches Claude through an API provider that the administrator selects. The selection changes how usage is billed, how developers authenticate, which compliance posture the organization inherits, and which features are available.

**Do you want one subscription and nothing to host?** Choose Claude for Teams / Enterprise. It puts Claude Code and claude.ai under one subscription with no infrastructure to run, and it is the default recommendation.

**Are you API-first, or do you prefer pay-as-you-go billing?** Choose Claude Console.

**Do you want to inherit the compliance controls and billing you already have with a cloud vendor?** Match the provider to the cloud:

| Existing cloud | Provider |
| :- | :- |
| AWS | Amazon Bedrock |
| GCP | Google Cloud's Agent Platform |
| Azure | Microsoft Foundry |

**Do developers need subscription features?** Five Claude Code features require a Claude subscription: cloud sessions, cloud scheduled tasks, Code Review, Remote Control, and the Chrome extension. An organization that deploys through Claude Console, Amazon Bedrock, Google Cloud's Agent Platform, or Microsoft Foundry should plan whether its developers also need Claude for Teams or Enterprise seats.

**Does the choice remove any network work?** No. Claude Code's proxy and firewall requirements apply whichever provider you pick.

**Do you want one endpoint in front of several providers, or request logs in one place?** That is the job of an LLM gateway, which offers a single endpoint across multiple providers and centralized request logging.